Two event planners left a conference-organizing firm last month, and a developer's offboarding script has a new to-do item: find the recurring Claude jobs that each person set up, fetch their details, and remove them.

That step cannot be written against the Compliance API. None of its endpoints lists scheduled tasks, retrieves one, or deletes one.

What a Claude Enterprise organization can read is what the tasks did. With a Compliance Access Key carrying the `read:compliance_user_data` scope, the remote session list returns cloud runs of Cowork scheduled tasks, and it can be filtered to specific users with IDs from List organization users. Most runs of Claude Code cloud scheduled tasks are not returned. The session endpoints are read-only, so the script can export transcripts but cannot delete sessions through them. Export first: when a user deletes a task, the sessions that its runs started are deleted too.